Jonas publishes a Claude Code plugin, and people keep editing his shell script by hand because each project wants a different size limit. He would like them to change a setting instead.

Pattern 10 in the hook-development skill of the plugin-dev toolkit, "Configuration-Driven Hooks," addresses this. A hook is Claude Code's event-driven automation, and here a JSON configuration file controls how the hook script behaves. The example script points at a file in the project's `.claude` directory:

```bash
CONFIG_FILE="$CLAUDE_PROJECT_DIR/.claude/my-plugin.local.json"

if [ -f "$CONFIG_FILE" ]; then
  strict_mode=$(jq -r '.strictMode // false' "$CONFIG_FILE")
  max_file_size=$(jq -r '.maxFileSize // 1000000' "$CONFIG_FILE")
else
  strict_mode=false
  max_file_size=1000000
fi
```

Because the values come from `.claude/my-plugin.local.json` under `$CLAUDE_PROJECT_DIR`, each project can set its own `strictMode` and `maxFileSize` while Jonas's script stays the same.